**Q: My queue kills PHP jobs at 30 seconds. With a 10-second Guzzle timeout on the Claude client I have plenty of margin, right? And which exception should I catch?**

The margin is gone. The Claude API PHP SDK retries an attempt that times out, and `'maxRetries'` defaults to 2. Wall-clock time can therefore reach the timeout times (`maxRetries` + 1), plus backoff: for you, 10 × 3 = 30 seconds before backoff is counted. Lower the timeout or the retry count:

```php
use Anthropic\Client;
use GuzzleHttp\Client as GuzzleClient;

$client = new Client(requestOptions: [
    'transporter' => new GuzzleClient(['timeout' => 10.0]),
    'maxRetries' => 1,
]);
```

That comes to 20 seconds plus backoff. Once the attempts are used up, the call throws `Anthropic\Core\Exceptions\APIConnectionException`.